At a regional sales office, reps press the buttons in a Zoom bot's lead alerts and nothing happens on the server that Nikhil maintains. When button clicks in Zoom Team Chat do not trigger webhooks, the troubleshooting guide in the Zoom plugin for Claude, from Anthropic's knowledge-work-plugins repository, offers a four-item checklist. Nikhil confirms that his webhook handler has an `interactive_message_actions` case, so that button clicks have code to handle them. He checks that the Bot Endpoint URL is configured correctly. He makes sure his server responds with status 200. Last, he confirms that webhook signature verification is passing on the requests Zoom sends. He works through all four items in turn to find the one that fails.